**No advancing, editing or creating envelopes during review**

Advancing a signing process, modifying a document and creating a new envelope are all off limits to Claude when it reviews contracts from DocuSign with Anthropic's Small Business plugin. In terms of DocuSign MCP tools, Claude is told never to use `triggerWorkflow` (or any other action that pushes an envelope along toward signature), never to use `updateEnvelope` to change the document, and never to use `createEnvelope`. These rules appear in `docusign-fetch.md`, which states of the plugin's contract-review skill that "this skill is review-only."